**How Base44 evaluates a new Claude model**

Base44, the vibe-coding platform, puts each new Claude model through a set of checks. The outline below draws on Anthropic's July 2026 customer story and notes what Base44 found with Claude Fable 5.

1. **Run evals across different app types.** Evals are tests that measure how a model performs. Base44's evals track three quantities: latency, cost, and build errors.

2. **Give the model building tests.** One of Base44's tests asks for a Minecraft clone, which shows how a model handles game physics and mechanics.

3. **Note what stands out.** For Claude Fable 5 there were two results. It completed tasks in far fewer turns, and the apps it built from the first prompt were more complete, covering edge cases that earlier models skipped.

Apart from these measurements, Head of Product Yoav Orlev called the decision on what to do next "a crucial one." He said earlier Claude models mostly took "a naive approach" to it. Faced with an error, they went on working the spot in front of them rather than searching for a fix that probably existed elsewhere in the code. That habit was his example of why they couldn't be trusted with work on the platform's core.

Base44's evals also turned out to have a hole, and Claude Fable 5 found it while rebuilding the company's system prompt. The evals did not test for cache hits. The omission mattered because changing a prompt can break the cache, which raises cost at the scale of millions of users. Claude Fable 5 flagged the blind spot and corrected it.